**Q: I keep seeing a retail AI guide from Anthropic mentioned. Did Anthropic come up with it on its own, or were actual retailers involved?**

Retailers were involved. The Enterprise AI Transformation Guide for Retail is Anthropic's guide for retail leaders, and the structured approach to adopting AI that it presents was developed by Anthropic while working alongside retail leaders like Shopify, L'Oréal, and Lotte Homeshopping. Those three companies are named as examples of the retail leaders Anthropic worked with, so they should not be read as a complete list. The approach itself covers laying a foundation, launching strategic pilots, and scaling what works. The guide is published on claude.com and is listed as a 34-minute read.